A marathon organizer's agent drafts volunteer rosters under a spending ceiling. When a job hits that ceiling, the treasurer asks what it actually cost, and the developer has been estimating from how long it ran.

Claude Managed Agents reports the figure on the event stream. When a session pauses at its spend cap, a `session.usage` event with the final cost comes immediately before the `session.status_idle` event whose `stop_reason.type` is `budget_reached`. Remembering the latest usage event is enough. In TypeScript, with `reportCost` as the app's own function:

```ts
let lastUsage
for await (const event of stream) {
  if (event.type === 'session.usage') lastUsage = event
  if (event.type === 'session.status_terminated') break
  if (event.type === 'session.status_idle') {
    if (event.stop_reason.type === 'requires_action') continue
    if (event.stop_reason.type === 'budget_reached') reportCost(lastUsage)
    break
  }
}
```

The session stays paused until its `budget` is changed or removed.